An agent that saves notes through the Claude API needs somewhere to put them, because the API supplies only the protocol for the `memory_20250818` tool and the application supplies the storage. The Claude Cookbook context engineering notebook from March 20, 2026 fills that gap in Python with its own file-backed class, `MemoryToolHandler`. An instance reaches the first research session through the `memory_handler` argument of the notebook's helper function:

```python
memory = MemoryToolHandler()
run_research_session(S1_TASK, memory_handler=memory, max_turns=15, label="memory/s1")
```

Here `S1_TASK` holds the research prompt. The handler guards against path traversal, and a production backend should also cap file sizes and total directory size.